A machine-learning engineer wants her Linux bot to hear what the other people in a Zoom session are saying so she can feed the sound into her own processing code. Starting the bot's audio only covers its own stream.

Receiving others' audio takes two parts in the Zoom Video SDK for Linux, according to the Zoom plugin's video-sdk skill in Anthropic's knowledge-work-plugins repository. First, the app calls `subscribe()` on `IZoomVideoSDKAudioHelper`, which subscribes to raw audio callbacks. Second, it implements the audio callbacks in `IZoomVideoSDKDelegate`. The counterpart call is `unSubscribe()`, spelled with a capital S.

```cpp
IZoomVideoSDKAudioHelper* audio = video_sdk_obj->getAudioHelper();

audio->subscribe();
audio->unSubscribe();
```

The route differs from video, where an app subscribes to each user's `GetVideoPipe()`. For audio, the subscription is made on the helper obtained from the `IZoomVideoSDK` object.